**Q: I've written tool handlers for Claude before. For web search, which function do I implement, and what goes in the tool_result I send back?**

You implement nothing, and you send no `tool_result`. Web search in the Messages API is a server tool, meaning it runs on Anthropic's infrastructure instead of in your code. The handler-and-result pattern you used for your own tools doesn't apply to it.

Your part is to declare the tool with a single entry in the request's `tools` list:

```json
{
  "type": "web_search_20260209",
  "name": "web_search"
}
```

The searches then execute on Anthropic's side, and their results show up in the response you receive.